Priyanka coordinates her company's response to a government solicitation. An amendment has just arrived, three writers are waiting for an outline, and she worries that a requirement will be missed somewhere between the original document and the change.

The govtribe-proposal-workflows skill, part of the GovTribe plugin for Claude, is meant for proposal compliance work like hers. It takes government solicitations and amendments and turns them into five kinds of material: compliance checklists, requirement matrices, annotated outlines, proposal workbooks and draft responses.

Because amendments are among its inputs, both of Priyanka's documents are in scope. The checklist and the requirement matrix address her worry about missed requirements, while the annotated outline gives her writers a structure. Drafting belongs with this skill in particular: the descriptions of govtribe-deep-dive, govtribe-market-intelligence and govtribe-pricing-data each say not to use them for proposal drafting.